AWS credentials authenticate the request when an organization's Workspaces are listed through Claude Platform on AWS. In curl, the `--aws-sigv4` option signs the call, and its argument names the region and `aws-external-anthropic`:

```bash
curl https://aws-external-anthropic.$AWS_REGION.api.aws/v1/organizations/workspaces \
    -H 'anthropic-version: 2026-10-21' \
    --aws-sigv4 "aws:amz:$AWS_REGION:aws-external-anthropic" \
    --user "$AWS_ACCESS_KEY_ID:$AWS_SECRET_ACCESS_KEY" \
    -H "x-amz-security-token: $AWS_SESSION_TOKEN" \
    -H "anthropic-workspace-id: $ANTHROPIC_AWS_WORKSPACE_ID"
```

The command also sends the session token and `anthropic-workspace-id` as headers. This is the AWS form of the List Workspaces endpoint, `GET /v1/organizations/workspaces`.